**Reporting write progress while receiving a pushed file**

A device receiving a file from the Claude desktop app reports progress through the counter `n` in its acks. After each piece of base64 data it returns the bytes written so far, and once the file is complete it returns the final size:

```
{"ack":"chunk","ok":true,"n":<bytes_written_so_far>}
{"ack":"file_end","ok":true,"n":<final_size>}
```

These answer `{"cmd":"chunk","d":"<base64>"}`, which repeats until the file is done, and `{"cmd":"file_end"}`. Before any data arrives, the desktop announces the file with a message such as `{"cmd":"file","path":"manifest.json","size":412}`, acked by `{"ack":"file","ok":true}`. This sequence is the per-file part of folder push in the Hardware Buddy BLE protocol.